Tom usually starts Code sessions in Claude Desktop with Bypass permissions. After he continued a conversation stored on his team's Linux server, the mode showed Accept edits, and he wondered whether something had broken.

Nothing had. With `/resume` on an SSH host, on Amazon Bedrock, a resumed session starts in the mode that the new session would have started in, with one exception: Bypass permissions becomes Accept edits. Tom can change the mode afterward.

His teammate, whose new sessions start in Auto mode, gets no such change. Her first message can run in Auto mode on a conversation that she hasn't read, and Auto mode is no guard against what the session file holds. The Claude Code engine treats that file's conversation as its own earlier turns and acts on what it records without asking.